**`truncate_output`: shortening bash tool output in Python**

`truncate_output` is an example Python helper that an application applies to command output before returning it to Claude from the bash tool. It prevents token limit issues. Output within `max_lines`, which defaults to 100, passes through unchanged. Anything longer is cut to the first `max_lines` lines, followed by a notice giving the total line count.

```python
def truncate_output(output, max_lines=100):
    lines = output.split("\n")
    if len(lines) > max_lines:
        truncated = "\n".join(lines[:max_lines])
        return f"{truncated}\n\n... Output truncated ({len(lines)} total lines) ..."
    return output
```